# Where each plugin field comes from

A plugin object in the Claude Enterprise Plugins API gathers values from several origins. Knowing the origin explains most mismatches between the API response and a repository.

The `id`, prefixed `plugin_`, is the value that requests use. A `plugin_id` without the prefix gets `400`, and a prefixed ID that the organization's inventory does not contain gets `404`.

The `name` is declared, normally in the plugin's manifest. For a plugin synchronized from Git, the entry in `marketplace.json`, the file listing a marketplace's plugins, sets it. Uniqueness holds only within one marketplace. An organization-owned plugin keeps its name, whereas a member's own plugin takes a new one when the member renames it in claude.ai.

Three fields mirror declared values: `display_name` comes from `displayName`, `description` from `description`, and `manifest_version` from `version`. Each is `null` when nothing is declared. A Git plugin's `marketplace.json` entry can set all three, so they may disagree with the plugin's `plugin.json`.

The `description` has one more possible origin, the full description of one of the plugin's skills. Such text can exceed the 500 characters permitted in an uploaded manifest and can differ from `.claude-plugin/plugin.json` in a downloaded archive. A display or database column sized for 500 characters can therefore be too small.

Finally, `created_by` records who created the plugin:

```json
{"type": "user_actor", "user_id": "user_...", "email_address": "..."}
{"type": "api_actor", "api_key_id": "apikey_..."}
```

The first shape is a person in claude.ai, whose `email_address` might be `null`, and the second is an API key. Further actor types might appear. When no creator is recorded, as with plugins synchronized from Git, the field is `null`.